An occupied path blocks both new files and renames in a Claude Managed Agents memory store, the public-beta collection of text files that outlasts sessions. Suppose `/team/roadmap.md` exists. Creating a memory at that location with `memories.create` fails with status `409`, and the error includes `conflicting_memory_id`. Renaming `/drafts/roadmap.md` onto it with `memories.update` also fails with `409`. Both calls, found under `client.beta.memory_stores` in the Python SDK, report the collision as `memory_path_conflict_error`.